**The role we gave Claude Tag can assume a couple of other IAM roles. When I cut off access, does revoking the main role's sessions cover those as well?**

Handle them separately. If the role can assume other roles and the Claude Tag connection allowed a host of the AWS Security Token Service (STS), revoke those other roles' sessions too. A broad wildcard counts: `*.amazonaws.com` in the connection's allowed AWS hosts includes STS.

Do this after stopping new sign-ins on the connected role, by changing its trust policy or removing the connection, and after revoking that role's own sessions. Keep in mind that revoking a role's sessions affects everyone who uses that role, not only Claude.